**Q: Why doesn't the Early Reachability Audit in Claude Security just add gates or patches in front of the exposed code it finds?**

Much of that code cannot be moved. The audit maps paths reachable early: before authentication, without victim interaction, or before a gating protocol state transition. A large share of that code is in use and must stay early-reachable, so it can only be audited.

For that reason, this stage of the Claude Security plugin's attack-surface-analysis skill outputs a ranked audit inventory and its findings, with proven traces, and not gates or patches. The inventory's job is to say where the audit effort goes first.